"I can't find the floor drawings," replies a construction-estimating agent on its first run on the contractor's own hardware. In earlier runs inside Anthropic's containers, the drawings for each bid were attached to the session and simply there.

The attachment mechanism was the `file` session resource, which in Claude Managed Agents (beta) is a cloud environment feature. Anthropic manages file mounting in a cloud environment. In a self-hosted sandbox, where the contractor's worker program carries out bash and file tool calls on its own machines, file mounting is managed by the contractor and `file` resources no longer work.

The fix is to stage the input files yourself, putting each bid's drawings where the worker's tools can reach them. The agent definition needs no replacement. The sandbox's files stay on the worker, though whatever a tool returns still goes to the Managed Agents service.